**Q: Am I right that "Investment Thesis & Risks" in an initiating-coverage report mixes reused material with new writing?**

That's correct. In Phase B of Task 5 (Report Assembly) of the initiating-coverage skill, from Anthropic's financial-services repository, Section 1 gets the level 1 heading "Investment Thesis & Risks". The reused part is the Risk Assessment extracted from the Task 1 company research markdown. Claude converts it to Word formatting, removing marks such as `##` and `**`, and adds it as paragraphs split at blank lines. The new part comes next: a level 2 heading, "Investment Thesis", followed by 800-1,200 words of freshly written thesis content based on all the analysis.